**Q: Someone told me the guy who made skills.sh wants a lot of today's skills to become obsolete. That sounds odd. Did he say that?**

He did. Andrew Qu, Vercel's Chief of Software and the builder of the skills.sh registry, said skills are great right now but that Vercel hopes many of them eventually become obsolete. A React best practices skill today covers things like using useEffect correctly or refactoring a component to prevent waterfalls. Qu predicts that such advice will be baked into models' preferences, while the skills people write grow more complex. He describes current skills as almost primitives that will be composed into fuller experiences, and compares the shift to going from JavaScript and jQuery to React to Next.js.